No preservation outside a customer's own encryption key happens without a matching event. When an organization uses customer-managed encryption keys (CMEK) and Anthropic preserves specific records under Anthropic-managed encryption, the organization can see both that it occurred and what purpose it served, because a reason code accompanies each occurrence. The place to look for these events is the Compliance API Activity Feed.